`cc-plugin-easel`, the mod built into Claude Code that gives Claude a tool for drawing charts, has two minimum versions. In general it requires Claude Code v2.1.321 or later. Team and Enterprise require v2.1.326 or later. A mod is a plugin made of event handlers that Claude Code calls in its own process. Version is not the only requirement for this one: it also needs sign-in with a claude.ai subscription and a supported platform, which means macOS or Linux outside WSL.